**Choosing an install command for your worker host**

Preparing a machine to serve a Claude Managed Agents self-hosted sandbox (beta) starts with picking an installer that suits it. Linux, macOS, and WSL accept `curl -fsSL https://platform.claude.com/install/ant.sh | sh`. Homebrew users on macOS can run `brew install anthropics/tap/ant`. With Go 1.26.11 or newer you can build from source and add the Go binary directory to `PATH`:

```bash
go install github.com/anthropics/anthropic-cli/v2/cmd/ant@latest
export PATH="$PATH:$(go env GOPATH)/bin"
```

Each route yields the `ant` CLI, which `ant --version` confirms.